**Q: I summed `amount` from Claude's cost report and got a number about a hundred times what we really spent. It says USD, so isn't that dollars?**

No. In `cost_report` results from the Usage & Cost Admin API, `amount` has to be divided by 100 to give US dollars. An `amount` of 1250 is therefore $12.50, not $1,250. The Claude Cookbook's cost CSV export does this conversion when it fills its `amount_usd` column. The value can be a string, so turn it into a number before dividing. In Python, with `result` as one entry of a bucket's `results` list:

```python
amount = result.get("amount", 0)
if isinstance(amount, str):
    try:
        amount = float(amount)
    except (ValueError, TypeError):
        amount = 0
amount_usd = amount / 100
```

Apply the division to each result or once to your sum.